An archived Claude Enterprise MCP tunnel still has its certificate authority (CA) on each cluster or host, where a new install could use it again. Backup copies may exist as well, and those should go when the CA is no longer in use by any install. The step that handles both, run install by install as the last part of removal, is "Delete the stored credentials".